`phone:read:call_log:admin` and `phone:read:call_log:master` are the two granular OAuth scopes that the Zoom plugin's scopes reference assigns to four Zoom Phone endpoints: Get call log details, Get call history, Get call history detail and Get call element. The reference, `granular-scopes.md`, belongs to the partner-built Zoom plugin for Claude in anthropics/knowledge-work-plugins. For these four endpoints it gives only the two suffixed forms, and a plain `phone:read:call_log` with no `:admin` or `:master` ending is not listed.